**Q: Terraform printed warnings about `-target` while I was removing Anthropic's roles from our EFS bucket. Should I abort?**

**A:** Those warnings are expected. What decides whether to continue is the plan: every resource it lists must be an `aws_iam_role` or an `aws_iam_role_policy`. If so, type `yes`.

For an Enterprise Frontier Safeguards (EFS, in beta) Amazon S3 bucket, use the removal command from your Terraform file's header. Run it in the folder that holds that file, with the region and values you used at setup. The aim is to remove only the roles and their policies, so that you keep your data. A later apply creates the roles again. Do this only after the storage destination's delete finishes or your Anthropic account team tells you to.